Losing data for good is the risk when customer-owned storage fails in an Enterprise Frontier Safeguards workspace, a beta feature on Claude Platform on AWS. Writes from Anthropic can't reach the bucket during an outage, and the clock runs from the time the data was sent. At about the 1-day mark, anything Anthropic has not recovered gets deleted. Report the failing bucket the moment you spot it, and direct that report to your Anthropic account team.